**How to clear open Safety Cases before changing a bucket**

In Enterprise Frontier Safeguards (beta) on Claude Platform, Anthropic writes Safety Cases, which are requests to investigate messages, to a workspace's Case bucket, and a team can answer by writing a response file there. Changing or removing that bucket, or the workspace's safety data bucket, too early means Anthropic might not read the response file. Work in this order.

1. **Read the evidence for each open case.** The Safety Case file's `object_key` locates each Transcript, a readable JSON copy of one prompt and Claude's response. It holds `id`, `request`, `response` (both in Messages API format, with `response` possibly `null`), `request_time`, `organization_uuid`, `workspace_uuid`, `source` and `schema_version`.

2. **Write the response.** A confirmed violation looks like this:

```json
{
  "schema_version": 1,
  "case_id": "rvc_01Hq3Zt8KpWv5NcR2yLbXs7D",
  "submitted_at": "2026-11-25T16:02:10Z",
  "determination": "violation",
  "policy_categories": ["cyber"],
  "verdicts": [
    {
      "item_id": "msg_01XFDUDYJgAACzvnptvVoYEL",
      "determination": "violation",
      "policy_category": "cyber"
    }
  ]
}
```

3. **Check the file format yourself.** Keep it to plain JSON no larger than 256 kB, with no key appearing twice and no byte order mark. Windows PowerShell 5.1 inserts such a mark, and the resulting file counts as no response. Anthropic won't tell you that a file is invalid.

4. **Upload with care.** Use the bucket's default encryption. Anthropic counts the first valid response that it reads, and the answer is fixed from then on. Replacement is possible only before that point.

5. **Wait for closure.** Leave both buckets in place until each open Safety Case has closed.

6. **Change or remove the bucket.**